# Self-test: predict what the Plugins API does

Each exercise describes a call or a plan involving the Plugins API for Claude Enterprise organizations. The *served version* is the plugin version that members receive, set with `POST /v1/organizations/plugins/{plugin_id}`.

**1.** The body is `{"served_version_id": "pluginver_01Jd5sK2nQ8wE4rT6yU1iO3p", "name": "sales-kit"}`.
*Answer:* `400`. `served_version_id` is required and is the only updatable field. Leaving it out, or sending `null`, `latest` or a value lacking the `pluginver_` prefix, fails the same way.

**2.** The body names a version of a different plugin.
*Answer:* `404`, because the ID is not a version of this plugin.

**3.** Content scanning is on, and the chosen version is one that members cannot be served.
*Answer:* `409 scan_pending` or `400 scan_failed`.

**4.** The change arrives while an upload to the plugin is in progress.
*Answer:* `409` with no `error_code`, which a concurrent served-version change also causes. Retry shortly. This differs from `409 skill_name_taken`, where a library-marketplace plugin's version has a skill whose name an organization skill now uses. That one is resolved by choosing another version, uploading one with the skill renamed, or removing the organization skill in claude.ai.

**5.** A pinned plugin with no version waiting is sent its current version.
*Answer:* No field changes, no event is recorded and the scan goes unchecked. The pin is still set through the API, which no field shows.

**6.** An administrator wants to hide a member-owned plugin temporarily.
*Answer:* This API can withhold it only by deleting it, and only in a `manual` marketplace.

**7.** A cleanup script finds its own key in a plugin's `created_by`, but one version's `created_by` is `null`.
*Answer:* It must not delete automatically. The plugin and every version, across all pages, need an `api_actor` with one of the pipeline's `api_key_id` values, since a delete also removes versions that others added.